"Shared prefix, varying suffix" names a Claude API prompt caching arrangement in which one user message holds two text blocks. The first block carries the context that all requests have in common and is marked with `cache_control` of type `ephemeral`. The second carries the question and has no marker, since its text differs every time. In the JSON request body it looks like this:

```json
"messages": [{"role": "user", "content": [
  {"type": "text", "text": "<shared context>", "cache_control": {"type": "ephemeral"}},
  {"type": "text", "text": "<varying question>"}
]}]
```